Chiara has been assigned to upgrade the Claude model behind a theater's box-office email responder. She has collected a pile of upgrade tips from old team chats, and they seem to concern several different models.

Migration guidance on Claude Platform is organized per model, so the work starts with naming the model she is moving to. The Migration Guide page lists the per-model guides:

```bash
curl https://platform.claude.com/docs/en/about-claude/models/migration-guide.md
```

The `.md` ending makes the request return Markdown. From that list, Chiara picks the guide for the target model, meaning the one that the responder will run on after the upgrade, and fetches it next. The lookup therefore takes two steps: the list first, then the specific guide. A coding agent doing the upgrade for her follows the same sequence before it edits any code.